**Q: I'm new to operating the Claude apps gateway. It logged a warning about a replica having too many requests open, and it mentioned 256. What does that mean?**

Each replica, meaning each running copy of the Claude apps gateway, sends 256 requests upstream at once. The warning tells you that a replica has more requests open than those 256.

This warning was added in Claude Code 2.1.274, released September 17, 2026. The same release added a startup log line that shows the limit, so you can see the figure in the gateway's log when it boots, without waiting for the warning to fire. Note that the comparison is made for a single replica: it is that replica's open requests measured against the 256 it sends upstream at a time.